**The 8D that came out of our `inspection-to-capa` run has D6 and D8 blank. I'm guessing that's deliberate rather than a failure?**

It is deliberate. An 8D is the eight-discipline corrective-action report, with sections D1 to D8. When the `inspection-to-capa` skill in the Claude for Manufacturing plugin drafts it at step 6, D1 to D5 and D7 are populated from the evidence. D6 and D8 stay as empty structured placeholders, because they need a real-world outcome and a human signature. If the plant's own 8D template is not available, the skill says to use the standard eight-discipline structure and flag that the controlled template was unavailable.